**Letting a Claude API summary request read the cached prefix**

A conversation that uses prompt caching already has its prefix stored, and the request that summarizes it can read that prefix too. For this to happen, five things should match the conversation's own requests: `cache_control`, effort, thinking, the system prompt, and the model. The advice applies to compaction on demand, the beta (`compact-2026-09-04`) in which a separate request returns the summary. In the Python below, `session_request` is your own helper that builds every request on the conversation, which keeps the settings identical.

```python
extra = {"betas": ["compact-2026-09-04"], "compaction": {"type": "summarize"}}
request = session_request(system, messages, **extra)
summary = client.beta.messages.create(**request)
```